**When `status.completed_at` is present, and when it is `null`**

`status.completed_at` sits inside the `status` object of a Claude Academy enrollment from the Admin API, and it exists only where `status.type` is `completed`. Its value is the time the member finished the course, or `null` if that date isn't known. Enrollments with any other status omit the field entirely, as this one does:

```json
"status": {
  "type": "in_progress"
}
```